The agreement rate of an LLM judge, a model serving as the grader, is the share of cases on which its verdict matches a label that a human assigned independently. In a Claude Platform eval it is measured on a few dozen such cases and then reported. Its role goes beyond tuning the judge prompt: it is the figure that gives a cautious eval owner grounds to trust a judge-graded taste metric, such as readability, at all.